**`/logout` and `claude auth logout` with MCP server logins**

`/logout` and `claude auth logout` started doing more on December 14, 2026, in Claude Code 2.1.347. Both ask MCP servers to revoke recently used logins where that is possible. Be aware that some servers also sign you out on your other computers as a result. The release added a warning that names any MCP server logins that could not be revoked.

```
/logout
claude auth logout
```